After moving every API token into files beside the self-hosted Agent Proxy for Claude Code, platform lead Oleander wants to be sure that a colleague who later pastes a token into claude.ai doesn't end up with it flowing through this proxy.

By default it would: the proxy accepts the secrets and tokens that Anthropic sends from credentials saved in the organization's settings. To refuse them, Oleander sets this in the proxy's environment:

```
SELF_HOSTED_AGENT_PROXY_ACCEPT_INLINE_SECRETS=false
```

The setting governs what passes through that proxy, not what gets saved. Anthropic still stores whatever anyone saves in the organization's settings. Credentials that hold a secret reference, meaning `secret:<id>` pointing to an entry in the proxy's secrets file, keep working.